For drafting the note used at a morning meeting, Anthropic's Claude for Financial Services repository (anthropics/financial-services on GitHub) provides a slash command described as "Draft a morning meeting note". No argument hint is offered with it, because the `argument-hint` field is set to `""`. That command is `morning-note`, part of the equity-research vertical plugin, and the file defining it sits at `plugins/vertical-plugins/equity-research/commands/morning-note.md`.

```
description: Draft a morning meeting note
argument-hint: ""
```